**Client ID and Client secret for OIDC in Claude for Government**

**Client ID** and **Client secret** are two fields in the OpenID Connect (OIDC) single sign-on form of Claude for Government. The Client ID is the application ID that the identity provider assigned when the app was registered. The Client secret is the secret that the provider generated for that application. Claude for Government stores the secret securely and never shows it again after the form is saved.